**A teammate says multiagent orchestration in Claude Managed Agents sits behind its own special flag. True?**

Your teammate is mistaken about the May 6, 2026 release. On that date, two features of Claude Managed Agents, multiagent orchestration and Outcomes, entered beta under the standard `managed-agents-2026-04-01` beta header.

Claude Managed Agents is Anthropic's fully managed harness for running Claude as an autonomous agent, and when it launched in beta on April 8, 2026, all of its endpoints required that same header. An integration that was already sending `managed-agents-2026-04-01` therefore had the right value for both additions. The May 6 release put multiagent orchestration and Outcomes in beta status, so plan around them as beta features as of that date.